`EnvironmentWorker`, the SDK worker for self-hosted Claude Managed Agents environments, updates the file-tool confinement lists for memory stores without help from your code. It adds the session's memory store directories to the `allowed_roots` / `read_only_roots` lists that `AgentToolContext` enforces. Those lists govern `read`, `write`, `edit`, `glob` and `grep` only, so they place no limit on what a `bash` command can reach.